**Q: I only have half an idea. What do I actually type to Claude Fable 5 in Claude Cowork?**

Anthropic suggests two prompts for evolving an idea into an output. The first asks Claude to interview you:

"Before you start, ask me everything you need to know to get this right."

The second asks for directions:

"Here is roughly what I want. Give me three ways you could take it, with a quick sample of each."

Both come from Anthropic's July 16, 2026 article "Working with Claude Fable 5 in Claude Cowork," which says the early stretch of a task, when you don't always know what you're trying to accomplish, is where the model can be a powerful thought partner.